**Is mount_path required for a file resource?**

*Claude Managed Agents, file attached to a session. Can I skip the path? And if I want it nested in folders, must those exist already?*

You can skip it. On a `file` resource in Managed Agents (beta), `mount_path` is optional, and a file without one lands at `/mnt/session/uploads/<file_id>`, named after its Files API ID.

If you do set it, make it an absolute path. Parent directories are created automatically, so nothing has to be prepared. Two TypeScript resource entries for comparison:

```ts
{ type: "file", file_id: file.id }
{ type: "file", file_id: file.id, mount_path: "/reports/q1.csv" }
```

The first appears at `/mnt/session/uploads/<file_id>`. The second appears at `/mnt/session/uploads/reports/q1.csv`, because mount paths are rooted under `/mnt/session/uploads/`.